**True or false: both 4.6 models think between tool calls if I set a thinking budget and send the interleaving beta header.**

False. Claude Sonnet 4.6 does, though the `interleaved-thinking-2025-05-14` header is deprecated there. Claude Opus 4.6 (`claude-opus-4-6`) does not. It accepts legacy manual extended thinking (`thinking: {"type": "enabled", "budget_tokens": N}`), but in that mode it doesn't interleave, meaning that it doesn't think between tool calls.

To have Claude Opus 4.6 reason about each tool result before its next step, send adaptive thinking in your Claude API request:

```json
{"thinking": {"type": "adaptive"}}
```

Interleaving is then automatic. Thinking is off by default on Claude Opus 4.6, so the parameter has to be set. In adaptive mode, you steer depth with `effort` inside `output_config` instead of a token budget.